**Q: I'm pretty new to this, so bear with me. My app gets a connection error whenever it calls the Claude API, and a coworker thinks our firewall might be in the way. If she's right, what's the fix?**

Configure your firewall or network settings to allow the connection to the Claude API endpoint. Your coworker's guess is a reasonable one, since this kind of error usually comes from an issue on the caller's end, and a firewall is one of the potential causes, along with the network and a VPN. You can test her theory by checking for firewall rules or network restrictions that block the connection, then changing the settings so it's permitted. Allowing the connection is one fix among several, so also ensure you're not on a VPN when you run the request.